Progressive disclosure, the mechanism by which Claude Skills load metadata first, full instructions on a match and reference files only when needed, lets a user have many Skills available without overwhelming Claude's context. A design Skill with a catalog of 400+ visual techniques shows the effect. Those techniques don't load until Claude actually needs to select some for a specific weakness in a design.